Customers running the Enterprise Frontier Safeguards beta on Claude Models on Google Cloud (Anthropic managed) or on Claude Platform on AWS must supply a bucket for Safety Cases and for readable prompt and response copies, called Transcripts. One bucket takes both, with no option to pick just one category. That choice is made in **Safety Case and Transcript storage** on the workspace's **Enterprise Frontier Safeguards** card.